`unsupported_region` is one of the error codes that the Claude API's beta External Storage endpoints can return. These endpoints, under `/v1/organizations/external_storage`, manage buckets that an organization registers from its own cloud account. The error carries HTTP status 400 and signals that the value of `provider_config.region` is not a region where External Storage is available. The details object has the type `BetaUnsupportedRegionErrorDetails`, which holds `error_code: "unsupported_region"`.